**Letting an agent look through a project folder**

Mei keeps copying file contents into prompts so her TypeScript agent can comment on her design notes. She would rather it list and read the folder by itself.

With the Claude Agent SDK, she can start the filesystem MCP (Model Context Protocol) server as a stdio server, a local process that talks over stdin/stdout. In code, that takes a `command` and its `args`, plus `allowedTools` entries, because MCP tools need explicit permission before Claude can call them:

```typescript
const options = {
  mcpServers: {
    filesystem: {
      command: "npx",
      args: ["-y", "@modelcontextprotocol/server-filesystem", "/Users/me/projects"]
    }
  },
  allowedTools: ["mcp__filesystem__read_file", "mcp__filesystem__list_directory"]
};
```

Mei replaces `/Users/me/projects` with a directory on her machine; the path has to exist for the server to start. A Python developer writes the same thing as `ClaudeAgentOptions(mcp_servers={...}, allowed_tools=[...])`, keeping the `"command"` and `"args"` keys.